# Claude Code's graphical and editor surfaces

The engine behind Claude Code is the same wherever it runs, but each surface suits a different working style. Three surfaces serve people who prefer a window or an editor to a bare terminal.

**Desktop.** The Claude desktop app gives Claude Code a graphical interface. Its strengths are visual diff review, where you inspect changes in a diff viewer, and parallel sessions, where several pieces of work proceed side by side. It also offers app preview and, with a supported plan, computer use.

**VS Code.** The Claude Code extension for VS Code puts Claude Code inside the editor, so you do not have to switch to a separate terminal. It provides inline diffs, an integrated terminal and file context.

**JetBrains.** A separate extension covers IntelliJ, PyCharm, WebStorm and the other JetBrains IDEs. It runs the Claude Code CLI in the IDE's terminal and adds a diff viewer and selection sharing.

Computer use, listed above for Desktop, is the feature that lets Claude open apps and control your screen on macOS. It depends on your plan. Desktop offers it with a supported plan, and the CLI offers it on macOS with a supported plan.

These three surfaces involve a trade. Scripting and the Agent SDK are available only in the CLI, and Desktop and the IDE extensions give up some CLI-only features in exchange for visual review and closer editor integration. You can still use several surfaces on one project, because local sessions in the CLI, Desktop and the IDE extensions all read the same settings, `CLAUDE.md` and `.mcp.json` files.